**Q: Why does the rest of Excel lag while Claude for M365 is working? Doesn't it run in the background?**

Office runs one step at a time. Claude for M365 sends each step to Office, such as a recalculation, a large read, or a big slide edit in PowerPoint, and then waits for Office to finish it. While Office is busy with that step, other actions can stall too, which is the lag you notice. Let each step finish, and avoid clicking, typing, editing, running macros, or starting a data refresh while Claude works.